**One string separates a US client from an EU client in Python**

Two Python clients for Claude Models on Google Cloud (Google managed), one for each multi-region endpoint, differ in a single argument. A multi-region endpoint sends requests to any region within the United States or within the European Union. The project ID stays the same, and the `region` passed to `AnthropicVertex` decides the geography:

```python
from anthropic import AnthropicVertex

project_id = "MY_PROJECT_ID"

us_client = AnthropicVertex(project_id=project_id, region="us")
eu_client = AnthropicVertex(project_id=project_id, region="eu")
```